An agent built on the Claude API may need Claude to reason about one tool's output before calling the next tool. Requests with adaptive thinking get this behavior automatically, while requests with manual extended thinking get it only where the model supports it. Thinking between tool calls and after tool results in this way is called interleaved thinking.